**Briefing: The Medidata plugin in the Claude marketplace**

Medidata has a plugin listing in the Claude marketplace on claude.com, where an "Add to Claude" link accompanies its description. The listing describes Medidata's MCP as providing tools for two purposes, named Platform Help and Predictive Site Ranking.

Platform Help is the documentation side of the plugin. A user who has a question about a Medidata product can query Medidata's platform documentation and look for the answer there. Three products are named as examples of what these questions can cover:

- Rave EDC
- Data Connect
- Clinical Data Studio

The wording "products like" presents these three as illustrations, so the list should be read as a set of examples rather than a complete catalog.

Predictive Site Ranking addresses a different problem, which is the choice of clinical trial sites. Medidata's listing says that it enables Intelligent Trials customers to predict which sites align with their enrollment goals. Two conditions frame that claim. The audience named is Intelligent Trials customers, and the stage of work named is protocol planning.

In short, Platform Help answers questions about Medidata's products from their documentation, and Predictive Site Ranking makes predictions about trial sites for a named group of customers.